**Q: Headline numbers from Gumroad's Claude adoption?**

Anthropic's Claude Platform case study on Gumroad, the e-commerce platform for digital creators, lists three results. New features shipped to production rose by 300%. Feature deployment became 4x faster with AI assistance. The third result has no figure attached: a "significant reduction" in context switching for engineers, who had been changing tasks to answer customer support tickets. The model Gumroad chose for this work was Claude 3.5 Sonnet. All three results are as reported in Anthropic's case study, which carries the title "Gumroad's customer support team ships code with Claude."